A long conversation in Claude Desktop has to stay within the model's context window. To keep it there, a session in either the Claude or the Code tab makes a single request for a summary of everything said so far and continues working from what the model returns. This summarize-and-continue step is called compaction.